A scheduled task in Claude Cowork is created by typing `/schedule` in the prompt or by opening Scheduled in the Cowork sidebar. It can run a customized skill each morning so that a clickable prototype follows its spec. For example:

```
/schedule Weekdays at 7am, check Prototypes/Invite-Flow for changes and re-run /design-handoff, rebuilding prototype/index.html and bumping the version stamp.
```

Each weekday at 7am, this task checks the project folder for spec or library changes, re-runs the `/design-handoff` skill from the Design plugin and rebuilds the HTML.